**The object form of `model`: three optional settings**

The object form of `model` on a Claude Managed Agents agent, the persisted configuration that sessions reference by ID, has the shape `{id, speed?, effort?, inference_geo?}`. Beside the model `id`, `effort` sets the effort level, `speed` selects fast mode, and `inference_geo` pins the geography that serves the agent's model requests. Two of these depend on the model: `speed` needs a model that has fast mode, and `inference_geo` needs a model that supports geographic inference pinning.

```json
{"id": "claude-opus-5-6", "effort": "high", "inference_geo": "us"}
```